**Does my `instructions` text get merged with Anthropic's own summary prompt when I compact on demand?**

No, there is no merging. On-demand compaction (a Claude API beta, enabled with the `compact-2026-09-04` header) asks Claude to summarize a conversation when you send the `compaction` parameter. Leave `instructions` out and the API falls back on its built-in summarization prompt. Supply a non-blank `instructions` string and that string becomes the whole prompt, with nothing from the default carried over. The string can be up to 16,384 characters long.

```json
{
  "compaction": {
    "type": "summarize",
    "instructions": "Summarize this trip-planning chat. Keep every booked date and city, and the user's latest open request. Do not call tools; respond with the summary text only."
  }
}
```

Because the default prompt is gone once you set this field, write the string as a complete prompt.